**Briefing: Link payments in Claude Duet**

**What was announced.** An entry in the Claude changelog dated October 21, 2026 said that Claude Duet can now pay with Link, which is Stripe's digital wallet. The entry is marked Beta and carries the title "Claude Duet can now pay with Link." The capability covers purchases that the user approves.

**Who can use it.** Three conditions decide availability. The user needs a Pro, Max, or Ultra plan, the feature is offered in the US, and the payment method has to be a US payment method.

**How the money moves.** Payment follows the user's approval of an amount through Link. After that approval, Claude Duet completes the purchase with a one-time card. The card is limited to the amount that the user approved.

**What Claude Duet can't access.** On the subject of financial details, the changelog states: "Claude Duet doesn't have access to your full card or bank account numbers." The statement names both kinds of number, card and bank account.

**Points to remember**

- The feature was announced as a beta on October 21, 2026.
- The wallet is Link, from Stripe.
- The eligible plans are Pro, Max, and Ultra, in the US, with a US payment method.
- The card that Claude Duet pays with is a one-time card, and the approved amount is its limit.